`enforceAvailableModels`, when set in Claude Code's managed settings (the settings an administrator controls), produces an enforced Default model that resolves through `modelOverrides` from managed settings only. An admin's mapping, such as a model version pinned to an Amazon Bedrock inference profile ARN, is honored in that enforced Default. Any `modelOverrides` entries that come from user settings or project settings do not affect it.